# Questions about Claude Code sessions that use `permissions.denyInsteadOfPrompting`

The setting `permissions.denyInsteadOfPrompting` (Claude Code v2.1.319 or later) denies tool calls that would otherwise wait for approval, so that a session keeps going with nobody at the keyboard.

**What does a typical configuration look like?**
In `~/.claude/settings.json`, this pair opens sessions in auto mode and refuses anything that would still end in a prompt:

```json
{
  "permissions": {
    "defaultMode": "auto",
    "denyInsteadOfPrompting": true
  }
}
```

**I turned it on, so why is my session still waiting?**
Two requests remain. The workspace trust dialog can hold the session, and so can approval of a project's MCP servers. Answer each one before you leave.

**Why is the session stuck in plan mode?**
Claude Code leaves out `ExitPlanMode` while the setting is on, along with `EnterPlanMode` and `AskUserQuestion`. Without that tool, a session in plan mode has no means of leaving it on its own. A teammate in an agent team is different and keeps both `EnterPlanMode` and `ExitPlanMode`.

**Why is my `canUseTool` callback never called?**
That callback and `--permission-prompt-tool` are permission hosts, meaning code that answers prompts for you, and Claude Code doesn't ask them under this setting. Approve calls from a `PermissionRequest` hook instead.

**Can that hook approve everything?**
No. Certain calls are refused before Claude Code asks any hook. In `auto` mode, for instance, `rm -rf ~` is denied at that earlier stage when no ask rule covers it.